For published entries, the official MCP Registry of Model Context Protocol (MCP) servers will, per its working group's charter, expose Server Cards along with local package-related metadata. Even so, the Registry Working Group's involvement stops at keeping the `server.json` server description schema aligned with Server Card. Ownership of the Server Card format and of how Server Cards are discovered rests with a different group, the Server Card Working Group.